A user who starts a swarm of agents in Claude Code without supplying a task list file gets help creating one interactively. Claude is told to ask how many agents to launch, then how tasks should be defined, then how the agents should coordinate, each time through the AskUserQuestion tool. The missing file is the condition for this mode. This behavior is written into the "Launch multi-agent swarm" slash command of the multi-agent-swarm plugin, which Anthropic's plugin-dev plugin shows as an example in its command-development skill.